**Annotated listing: one prompt change to a Claude Managed Agents agent, line by line (Go)**

This Go fragment changes the system prompt of an existing Managed Agents agent and then counts the agent's versions. It uses the Anthropic Go SDK (`github.com/anthropics/anthropic-sdk-go/v2`), where these calls sit in the beta namespace `client.Beta`. The variable `agent` holds an agent created earlier, and `ctx` is a `context.Context`.

```go
updatedAgent, err := client.Beta.Agents.Update(ctx, agent.ID, anthropic.BetaAgentUpdateParams{
    Version: anthropic.Int(agent.Version), // (1)
    System:  anthropic.String("You are a helpful coding agent. Always write tests."), // (2)
})
if err != nil { // (3)
    panic(err)
}
fmt.Printf("New version: %d\n", updatedAgent.Version) // (4)

count := 0
iter := client.Beta.Agents.Versions.ListAutoPaging(ctx, agent.ID, anthropic.BetaAgentVersionListParams{}) // (5)
for iter.Next() { // (6)
    _ = iter.Current()
    count++
}
if err := iter.Err(); err != nil { // (7)
    panic(err)
}
fmt.Println("versions:", count)
```

1. `Version` names the version that the update starts from, wrapped in `anthropic.Int`.
2. The new value goes in the same struct. Here it is a replacement system prompt, wrapped in `anthropic.String`.
3. The error is checked before anything is read from `updatedAgent`.
4. An update that changes the agent produces a new version, because each version is immutable. Its number is on the returned object, so this line reads `updatedAgent.Version`.
5. History lives on the `Versions` sub-resource. Given the agent ID and an empty params struct, `ListAutoPaging` returns an iterator that pages through all versions automatically.
6. `Next()` is the loop condition, and `Current()` yields the agent version at the present position. This loop discards the value because it only counts.
7. `Err()` runs once the loop is over and reports any failure during iteration. The count is printed only after that check passes.